Tomás, a graduate student in a robotics lab, wants to experiment with the code of the Anthropic Computer Use Demo, the `computer-use-demo` project in the anthropics/claude-quickstarts repository. He wonders whether he must build the container's contents himself before he can start.

He doesn't have to. A Docker image is the package from which a container is started, and in the demo's development workflow, building it by hand is an optional step:

```bash
docker build . -t computer-use-demo:local
```

This command builds the image and tags it `computer-use-demo:local`. The step can be skipped because the development `docker run` command accepts either of two image names as its last argument. If Tomás builds manually, his command ends with `-it computer-use-demo:local`. Otherwise it can end with `-it ghcr.io/anthropics/anthropic-quickstarts:computer-use-demo-latest`.